**Timeline: How Mutiny Moved from Single-Task AI to an Agent Platform on Claude**

Mutiny is a software startup whose AI agents build sales materials in a customer's own brand. Anthropic's case study of the company describes the following sequence. Only two of the steps carry dates.

**2022.** Mutiny started integrating large language models. The AI could lift styling from a website, write text variations aimed at different target companies and carry out basic research. Every task required its own well-defined guardrails, and there was no way to combine the tasks in new ways.

**The arrival of Claude Opus 4.** This release changed what Mutiny chose to build. Co-founder and CTO Nikhil Mathew said: "We really saw an opportunity to re-architect the whole system and make this a very agent-first experience."

**A weekend of testing.** Mutiny had been refining its system prompt together with Anthropic's team, borrowing techniques from Anthropic's frontend design research to move output away from Claude's default design patterns and toward more varied, distinctive work. Mathew called the result "the highest benchmark we had achieved on our internal design eval," and noted that the outputs were both high in quality and much wider in range.

**Late January 2026.** Claude Opus became Mutiny's default model. From that point the company measured a 3x improvement in design satisfaction, using the asset quality ratings that users give inside the app. CEO and Co-founder Jaleh Rezaei treated the Opus upgrade as an inflection point: "Once we put in Opus, the product worked. It enabled us to have a public launch."

**The stated next step.** Mathew said Mutiny planned proactive preparation, meaning that the right materials would be generated automatically before a sales rep opens the app, "so that they're just prepared for you when you need them."